**Comparison: a bundled script versus code that Claude writes mid-task**

Consider a custom Agent Skill, a directory of instructions and files that Claude uses from its code execution environment. The Skill needs a step that checks a completed form, and there are two ways to supply it.

**Approach A: describe the check in prose.** Claude has to generate the checking code while it works on the task.

**Approach B: ship `validate_form.py` in the Skill.** Claude runs the script through bash. Its code never loads into the context window. Tokens go only to the output, which might be "Validation passed" or a specific error message. A bundled script is far more efficient than having Claude produce equivalent code during the task.

Approach B also gains reliability, which is the particular strength of code in a Skill: scripts provide deterministic operations.

Scripts are one of three types of bundled (Level 3) content, and the other two suit different jobs:

* *Instructions* are additional Markdown files holding specialized guidance and workflows. Choose them for flexible guidance.
* *Resources* are reference materials such as API documentation, database schemas, templates or examples. Choose them for factual lookup.
* *Code* means executable scripts such as `fill_form.py` or `validate.py`.

All three cost nothing until Claude accesses them, but they differ afterward. Reading a reference file places its content in context. Running a script places only the output there, so a long script with a one-line result contributes one line.